**Headers accepted by Update a Vault**

Update a Vault (`POST /v1/vaults/{vault_id}`), a Claude API endpoint in the Managed Agents beta, accepts three headers that are each marked optional. `anthropic-version` is a string. `anthropic-beta` is an array of beta names, of type `AnthropicBeta`. `anthropic-workspace-id` is a string. The endpoint modifies a vault, which is the object that stores credentials for agents to use during sessions.